**Q: Can I stop Claude Code from saving transcripts? I have a throwaway script that fires lots of one-off prompts and I don't need any of them kept.**

You have two options, and they differ in scope. A transcript is the file Claude Code writes to record a session.

For a single non-interactive run, add the `--no-session-persistence` flag to `claude -p`:

```bash
claude -p --no-session-persistence "list the files in this folder"
```

For wider coverage, set the `CLAUDE_CODE_SKIP_PROMPT_HISTORY` environment variable. It suppresses transcript writes in interactive sessions, `-p` sessions, and Agent SDK sessions alike.

The flag suits your script, since it affects only the run you attach it to. It is meant for `claude -p`, so interactive or Agent SDK sessions need the environment variable.